The `allowed-tools` line in the frontmatter (the metadata block at the top of the file) of `.claude/commands/dedupe.md`, the dedupe command in the anthropics/claude-code repository, reads:

```
allowed-tools: Bash(./scripts/gh.sh:*), Bash(./scripts/comment-on-duplicates.sh:*)
```

It lists two Bash entries. The first is `./scripts/gh.sh`, the repository's script for interacting with GitHub. The second is `./scripts/comment-on-duplicates.sh`, the script that posts likely duplicate issues as a comment.